Rolling out to a few hundred laptops without touching each one

Marta runs IT for a design agency where everyone has a Google Workspace account. She wants staff to reach Claude models through the company's Google Cloud project, and she does not want to copy a key file onto every laptop.

In-app Google sign-in for Claude Desktop on 3P, with Google Cloud's Agent Platform (formerly Vertex AI) as the inference provider, fits her case. It requires no per-device preparation, and users sign in with their Google account inside the app.

The work happens centrally. Marta creates a Google OAuth client in her own Google Cloud project, because Anthropic neither provides nor operates an OAuth client for this flow. She then puts that client's ID and secret into the managed configuration, the settings her organization pushes to Claude Desktop, and distributes it to the laptops.